`autoUpdaterEnforcementHours` ("Auto-update enforcement window") sets the hours before a downloaded update force-installs in Claude Desktop on 3P (third-party deployments). It is an integer from 1 to 72, available since version 1.2581.0, and it applies only when auto-updates are enabled. Unset, the app restarts after 72 hours once the device has been idle for 10 minutes, and on macOS it also waits up to 72 hours while the keychain is locked. With any number, even 72, the app restarts when time is up even if the user is active.